If Anthropic's Compliance API rejects a key of a type it accepts, meaning a Console Admin API key (`sk-ant-admin01-...`) or a Compliance Access Key (`sk-ant-api01-...`), the bare 404 `Not found` is never the answer, whichever endpoint was called. A missing or wrong-type key is treated differently and normally gets that 404, except at `GET /v1/compliance/organizations/{organization_id}/security_posture` and `GET /v1/compliance/organizations/{organization_id}/settings`. For those two endpoints, and for a right-type key that fails to authenticate anywhere, the status is 401 Unauthorized.